**The last message of a follow-up request in Claude API tool use**

When Claude asks for tools, its response contains `tool_use` blocks, and the application answers with `tool_result` blocks. The expected reply is a single user message that opens with a `tool_result` and contains one for every `tool_use` block. This layout matters beyond validity. An application that returns results one per turn leaves a history that is the likely reason Claude calls tools sequentially where parallel calls would serve better.

Leaving an ID unanswered, or placing text first, produces `tool_use ids were found without tool_result blocks immediately after`. The remedy is to answer each block and to move any text behind the results.

A stricter rule holds when a server tool is still waiting to run, that is, when a `server_tool_use` or `mcp_tool_use` block lacks a result block. If that response stopped with `stop_reason` `tool_use`, content after the results causes `was found without a corresponding ... block`. Here the user message holds the `tool_result` blocks, one per client `tool_use` block, and nothing else.

After `stop_reason` `pause_turn` with a waiting server tool, no user message is added at all. The request ends on the paused response as an `assistant` message, and a user message after it triggers the same `was found without a corresponding ... block` error.

Some decisions can no longer be made in the follow-up. An application that wants `disable_parallel_tool_use` to apply must include it on the request that returns `tool_use`, because adding it afterwards leaves earlier tool calls unaffected.